**Prompt hooks and agent hooks in Claude Code: which fits which decision**

A prompt hook (`type: "prompt"`) sends your prompt and the hook's input data to a Claude model in a single call, so it fits decisions that the input data alone can settle. An agent hook (`type: "agent"`) spawns a subagent that can inspect files and run commands, so it fits decisions that must be verified against the actual state of the codebase. The agent type is experimental in Claude Code: its behavior and configuration may change, and command hooks are preferred for production workflows.